**Worked example: reviewing one linked customer's usage**

A platform offers Anthropic's linked billing (beta), in which customers link their Claude Console organizations and Anthropic bills them directly. One customer's requests are normally sent as customer-paid, with `billing_policy` and `bill_to` set to `user_profile`. For two days that customer was out of credits, and the platform covered the gap by resending requests without `billing_policy`, which makes them platform-paid. An account manager now wants to know what happened.

**Choosing a view.** Two are available: the User profiles page in the Claude Console, and the Usage and Cost Analytics API (beta) with results grouped by `user_profile_id`. For a single customer the Console is enough, so the manager opens User profiles and selects the customer to see its usage.

**Reading the spend.** The spend looks small beside the usage. That is the correct result, because the platform's spend on this page is only what the platform paid on the customer's behalf. Here it reflects the two covered days. What the customer itself pays is never shown to the platform.

**Reading the usage.** The usage covers the customer-paid requests and the platform-paid ones together. The API would give the same coverage, since both views take in every request for the customer regardless of who paid.

**Separating the two.** To list which requests were billed to the customer, the manager turns to the platform's own log, which noted the payer as each request went out. Platforms using linked billing should keep such a record of customer-paid requests themselves.